**Advice text that became unreadable after an advisor-only upgrade**

If an application read the advice from the beta advisor tool and now receives encrypted content, look at which model is advising: Claude Fable 5.2 encrypts what it returns in that role. Code that consumes the advice text needs review before such an upgrade goes out. Compatibility is not the obstacle, because no executor model (the one consulting the advisor) rejects this advisor. The executor can stay on its current model while the advisor tool's `model` is set to `claude-fable-5-2`.